Why would an unchanged system prompt be written to Claude's prompt cache a second time partway through a long conversation? One cause is threshold compaction, the Messages API beta (`compact-2026-01-12`) that summarizes older context at a token trigger. The fresh summary needs its own cache write, and when no additional `cache_control` breakpoints exist, the cached system prompt loses its validity and gets re-cached alongside that summary.